Who last changed a memory (a text document in a memory store) is recorded on a memory version: follow `memory_version_id` to the version holding the current content and read its `created_by`. When that change happened is available directly from the Anthropic Terraform provider's `anthropic_beta_bedrock_memory` data source, in `updated_at`. The memory's creation time is in `created_at`, and each of the two values uses the RFC 3339 format.